An engineer on a Claude-based data-cleaning agent searches saved transcripts for a narration phrase that the system prompt asks the model to say. The phrase turns up in every single run, and she concludes that the instruction is always obeyed.

Her count may be inflated. If the transcripts contain the prompt, and the prompt contains the phrase, the search finds the instruction itself. When measuring engagement (how often the model produces the artifact an instruction demands), the prompt's own occurrences of each marker have to be subtracted. Without that correction, static text passes for model behavior.

For each marker, she counts its appearances in the transcript and removes the number contributed by the prompt. Only the corrected figure should guide a cost-reduction edit on the Claude API: a result near zero means the text is being ignored.